Two clusters serve a subtitle-translation service: one on Amazon EKS, and one on Google Kubernetes Engine (GKE) with Dataplane V2. On the GKE side, agent sandboxes can reach only a few named hosts, and the platform engineer plans to copy that setting to EKS. Both clusters run Claude Managed Agents (beta) sessions through the `cma-sandboxes` Helm chart, which gives each session its own pod.

The setting doesn't carry over. The host allowlist comes from setting `egress.mode` to `fqdnGke`, which is offered solely on GKE with Dataplane V2. On EKS, on other clusters, and on GKE without Dataplane V2, the default is the only mode. Sandboxes there can reach the public IPv4 internet, while private address ranges, the cloud metadata server, and the addresses in `egress.clusterCIDRs` are blocked. The engineer can add addresses to that blocklist, but the chart can't restrict EKS sandboxes to named hosts.